To make sure only pushes to one repository's main branch can get a Claude API token, describe that workload in the federation rule. Useful details are the repository, who owns it, the branch or environment, and what triggered the run. IDs are the safer identifiers, because after a deletion or rename somebody else can take the old name. These details go in the `claims` that the Workload Identity Federation rule matches, and on GitHub Actions the repository is given by the `repository_id` claim.